Nadia's email assistant for a property management office runs for weeks at a time, and every button that the chat agent has ever proposed stays in memory. She wants the old ones cleared out.

The TypeScript `ActionsManager` class, from the Actions Specification (v2) of the email-agent demo in the anthropics/claude-agent-sdk-demos repository, has an optional method for this. It deletes old action instances, the pre-filled operations behind those buttons:

```typescript
pruneInstances(maxAge: number = 3600000) { // 1 hour default
  const now = Date.now();
  for (const [id, instance] of this.instances) {
    const age = now - new Date(instance.createdAt).getTime();
    if (age > maxAge) {
      this.instances.delete(id);
    }
  }
}
```

`maxAge` is in milliseconds, and the default of `3600000` is one hour, measured from each instance's `createdAt`. Executing a pruned instance afterwards returns "Action instance not found". If staff click buttons later in the day, Nadia should pass a larger `maxAge`.